How is a cap table structured? What makes a product roadmap defensible? What should an enterprise software contract include? Questions like these once had a single answer, "Find someone who knows," which could cost a bootstrapped or pre-seed founder building time or possibly a portion of early capital paid to a consultant. Anthropic says founders now have AI to ask. In "The founder's playbook: Building an AI-native startup," this capability is called conversational intelligence and research and is described as an "on-call expert for every domain."